**Tracing which Claude workspace a Terraform run will touch**

To predict where the Anthropic Terraform provider acts, look at what fixed the credential's workspace. If the key's own scope fixed it, the credential is a workspace-scoped Developer API key. A choice made at sign-in, with the organization's default workspace as fallback, applies to a login. A rule's workspace applies to a federation profile; when the rule covers more than one workspace or all of them, the profile file's own `workspace_id` decides, and the provider block's value doesn't. The login and federation cases hold unless `org:admin` is the only OAuth scope.